**Reference card: availability of the Claude code execution tool**

Code execution gives Claude a sandboxed container for Bash commands and file work. This card records which models and platforms offer it and how long its data is kept.

*Models, by family*

| Family | Model IDs |
|---|---|
| Fable | `claude-fable-5-2`, `claude-fable-5-1`, `claude-fable-5` |
| Mythos | `claude-mythos-5-2`, `claude-mythos-5-1`, `claude-mythos-5`, `claude-mythos-preview` |
| Opus | `claude-opus-5-6`, `claude-opus-5-5`, `claude-opus-5`, `claude-opus-4-8`, `claude-opus-4-7`, `claude-opus-4-6`, `claude-opus-4-5-20251101` |
| Sonnet | `claude-sonnet-5-6`, `claude-sonnet-5-5`, `claude-sonnet-5`, `claude-sonnet-4-6` |
| Haiku | `claude-haiku-5-5`, `claude-haiku-4-5-20251001` |

*Platforms.* The tool has stable status on four platforms: the Claude API, Claude Platform on AWS, Claude Models on Google Cloud (Anthropic managed) and Microsoft Foundry (hosted on Anthropic).

*Two model-specific notes.* For Claude Mythos Preview, code execution is supported on the Claude API and Microsoft Foundry. Claude Haiku 4.5 accepts the `code_execution_20260120` and `code_execution_20260521` tool types without gaining their extra features. Programmatic tool calling (sandbox code calling the request's other tools) is unavailable on that model, as is the REPL state persistence that relies on it, so those two versions act like `code_execution_20250825` there.

*Data retention.* Container data is retained for as long as 30 days. The code execution tool is not eligible for zero data retention, usually abbreviated ZDR.